A debate-practice app gives each student a weekly usage allowance. Its home-made meter adds up the text that reaches the browser: the rebuttal, plus a few short lines about what Claude was working on. The API bill is higher than the meter predicts.

The meter misses the reasoning. The short lines are thinking titles, a beta Messages API feature enabled by streaming, `thinking.display` set to `"titles"`, and the `thinking-display-titles-2026-12-01` header. Titles determine what the stream shows in each thinking block. They do not shrink the charge: the request is billed for the full thinking tokens, even if only a few status lines, or none, were displayed.

The length of the titles is therefore the wrong input for the allowance. The developer should base it on the full thinking tokens, and Anthropic's Thinking pricing page shows how to measure them.